# Glossary of Sign in with Claude credentials and random values

The terms below name what an application's back end creates or sends when it signs users in through `auth.claude.com`. The feature is in beta, so parameters can change.

**Client assertion.** A JSON Web Token (JWT) with a short lifetime, issued by your identity provider, with which the app authenticates itself. Its `aud` claim must equal the **Expected audience** on the app's **Client authentication** tab.

**`client_assertion` and `client_assertion_type`.** The pair of fields that carries the assertion. The first holds the JWT. The second states its type, `urn:ietf:params:oauth:client-assertion-type:jwt-bearer`.

**`client_secret`.** The field that replaces that pair when the app has a client secret.

**Public client.** An app with no client assertion, which omits both assertion fields.

**`state`.** A random value that the back end makes in Step 1, the redirect to Claude, and compares in Step 2, when the callback arrives.

**`nonce`.** A second random value from Step 1. Its check comes in Step 4, validation of the ID token.

**Code verifier.** The third random value, part of Proof Key for Code Exchange (PKCE). It never goes in the authorization URL. The back end sends it in Step 3, when it exchanges the code for an ID token.

**Code challenge.** The `S256` hash of the code verifier, and the only form in which the verifier is represented in the authorization request. PKCE with `S256` is mandatory.

`state`, `nonce`, and the code verifier are new for every sign-in, and the back end stores all three with the user's browser session.